A paralegal at a hotel group has two questions before the quarter closes. Which supplier contracts are about to roll over while there is still time to cancel? And what does the indemnity clause in the linen contract say now that it has been amended three times? The `commercial-legal` plugin in Anthropic's claude-for-legal repository has a separate command for each:

```
/commercial-legal:renewal-tracker
/commercial-legal:amendment-history
```

The first tracks renewal deadlines. It can show, for example, what is renewing in the next 90 days so that she doesn't miss a cancel-by window, the period in which a contract can still be cancelled before it renews. The second traces a clause across a contract's amendments and shows how it has evolved, which answers her question about the indemnity wording.